**System requirements for the Python MCP client tutorial**

The Python version of the Model Context Protocol (MCP) tutorial "Build an MCP client" (docs version 2026-07-28) has four prerequisites:

- A computer running macOS, Windows, or Linux
- Python 3.11 or higher
- The latest version of `uv`, the tool used to create the project and add its packages
- The Python MCP SDK, version 2.4.0 or higher

The SDK version is a firm requirement: the tutorial must be followed with 2.4.0 or a later release.